Tracking attendance, running workflows after a meeting, automating recording downloads, processing meeting lifecycle events on a backend, and building a standard event-driven architecture all lead to the same recommendation in the Zoom plugin for Claude. Its event-subscription guide advises server-side HTTP events for these jobs, through the skill chain `zoom-rest-api` → `webhooks`. The guide names this pattern REST API + Webhooks.